Remote Control, the Claude Code feature that connects phones and claude.ai/code to a running session, changed its handling of account switches in version 2.1.234 (August 17, 2026). When the computer was signed in to a different claude.ai account or organization, the running Remote Control session stopped within seconds and said why. Previously the switch produced a misleading HTTP 404 hours later.